**Finding concerts, games and theater: the Ticketmaster listing's claim**

Discovering an upcoming concert, sports game or theatrical production and then securing a seat is the job that one Claude marketplace listing describes. That listing, on claude.com, belongs to Ticketmaster. It states that the Ticketmaster app "puts the world of live entertainment in your hands", and it promises that people can find events they love and get their seats in just a few taps.